**Getting a console-managed Claude Desktop device through a proxy**

If Claude Desktop devices need a network proxy, an administrator who moves them to the Enterprise Admin Console still has to deploy a managed profile (a macOS configuration profile, a Windows registry policy, or `/etc/claude-desktop/managed-settings.json` on Linux). The reason is that the console has no way to set proxy configuration. What stays behind in that profile is the set of network proxy keys. Note that a proxy-only profile makes the device use 24 hours for `relaunchEnforcementHours`, whatever the console specifies.